**HIPAA configuration in Claude: where in settings?**

Look in Admin settings, under Data and privacy. The HIPAA configuration for a Claude organization appears there, alongside links to the Business Associate Agreement (BAA) and the guide. Setup is self-serve for eligible admins on Claude Enterprise and the Claude Platform (API), who review and accept the BAA, download the implementation guide, and enable the configuration in one flow. Enabling it is permanent, because the HIPAA configuration can't be turned off. Some features aren't covered, and Anthropic directs customers to the lists in the Help Center and the API docs for the details.